**Q: Okay, I just installed the Endor Labs plugin in Claude Code. What do I actually type to get going?**

You use plain-language prompts. The marketplace listing for the Endor Labs Agent Kit plugin suggests these once the plugin is installed:

```
set up endorctl
install and authenticate with Endor Labs
scan this project for vulnerabilities
```

The first prompt installs and configures endorctl, the Endor Labs CLI. The second gets you started with your Endor Labs credentials. The third runs a security scan on your codebase. The listing offers them as prompts to try, so they show the kind of request that the plugin responds to.